Two retries is what an Anthropic SDK client makes by default, and that is too few for an agent whose tools run for minutes. Consider a loop that uses async tools on the Claude Messages API, where a slow custom tool call gets a `tool_result` with `status: "running"` and its outcome is sent later. During a short API overload, the loop can run out of retries and end within seconds, and the loop's `finally` block then stops the jobs that haven't finished. The setting to raise is the client's retry count, for example `max_retries=10`.